The `description` of a schema property can carry structure that the schema itself no longer spells out. This matters for programmatic tool calling on the Claude API, where Claude's code calls tools through code execution version `code_execution_20260120` or later and a recursive `$ref` in `input_schema` is rejected. The self-referencing property becomes a plain `{"type": "object"}`, and its `description` explains the expected shape:

```json
{
  "type": "object",
  "properties": {
    "name": { "type": "string", "description": "Category name" },
    "parent": {
      "type": "object",
      "description": "Parent category, with the same name and parent fields as this object"
    }
  },
  "required": ["name"]
}
```